**What a local connector's privacy policy covers**

A privacy policy for a local connector (a local MCP server) in the Claude Connectors Directory has five required topics: data collection practices, usage and storage, third-party sharing, data retention, and contact information. Each topic must be covered. A policy that leaves one out is incomplete, and an incomplete policy results in immediate rejection, the same outcome as having no policy.